**`CLAUDE_CODE_RESTRICTED` in Claude Code**

`CLAUDE_CODE_RESTRICTED` is the environment variable counterpart of Claude Code's `--restricted` command-line flag. With the value `1`, the session starts in restricted mode, exactly as if the flag had been passed. Claude Code ignores this variable when it appears in a settings file's `env` block, so export it in the shell instead. Version v2.1.248 or later is required.

```bash
export CLAUDE_CODE_RESTRICTED=1
claude
```